**related-skills-surfacer: user control settings**

The related-skills-surfacer skill in the legal-builder-hub plugin of Anthropic's claude-for-legal repository is controlled through the new skill notifications setting, kept in:

```
~/.claude/plugins/config/claude-for-legal/legal-builder-hub/CLAUDE.md
```

The setting has three values:

- **All** surfaces any match.
- **Matching practice profile** filters suggestions by the user's practice profile and is the default.
- **None** turns the skill off.